**Pass rate and cost per task: the two eval metrics**

Pass rate and cost per task are the two numbers that an eval should report before anyone optimizes the cost of an agent on the Claude API. An eval here is a set of test tasks with known correct outcomes. Pass rate is the share of those tasks the agent gets right, and it establishes a quality bar. Cost per task is the figure being driven down. Tracking both shows whether a cheaper configuration has degraded the agent.